Swap-only cells, in a cost-reduction program for a Claude app, are model-and-effort combinations where the model was changed and the prompt was left unaudited. In an earlier program, cells with an audited prompt scored far above them on the same eval. The comparison suggests that the pre-grid mechanical audit, Step 1, recovers much of the quality gap. For the down-left re-probe, the one-cell retest of a cheaper configuration after prompt tuning, this counts as suggestive evidence and not as a measurement.